Two teammates at a ticketing company are customizing their assistants. Dev wants the customer-facing one to follow the trade's own rules of conduct, and Hana wants the operator-facing one kept away from certain listing fields.

Both are covered by `/scaffold-commerce-agent`, a command in the commerce-builder Claude Code plugin. For a shopping agent, the domain's conduct rules go in `domain_rules`, one prompt bullet each. Dev can look at the travel, telecom, and entertainment examples in the anthropics/commerce-agents repository, which all set them.

For a merchant agent, the command extends three guardrail tuples: `protected_fields`, `price_bearing_fields`, and `listing_update_blocked_fields`. Hana should note the warning that comes with this: assigning a tuple replaces the defaults. If she assigns only her new field names, the default entries are gone, so the tuple she assigns needs to include them too.